**Scope and managed lock of `sandbox.filesystem.disabled`**

`sandbox.filesystem.disabled`, the Claude Code key that skips the sandbox's filesystem isolation, has user or managed scope: `~/.claude/settings.json` or the settings your organization deploys. Claude Code ignores a `true` from user settings or the `--settings` flag when managed settings do any of the following:

* set the key to `false`
* set another `sandbox.filesystem` key
* list a `sandbox.credentials.files` entry with `"mode": "deny"`
* set `sandbox.credentials.preset` to `"standard"`

Valid `mask` entries, `envVars` entries, and `Read` or `Edit` deny rules don't lock the key.